**Q: Our third-party Claude Desktop deployment gets its model configuration from a bootstrap server. I was told Claude Code sessions don't pick that up. Still true?**

That information predates Claude Desktop v1.21459.0. In that release, dated 2026-07-14, bootstrap-delivered model configuration began to be forwarded to Claude Code sessions in third-party (3P) deployments. "Bootstrap-delivered" means the configuration that reaches the app through the deployment's bootstrap server. So with v1.21459.0, the model configuration your bootstrap server delivers is passed on to Claude Code sessions. If those sessions don't reflect it, check which Claude Desktop version the computer is running, because the forwarding arrived with that release.